**What does a prompt for the Similarweb plugin in Claude look like? I'm new to this and don't know how to phrase things.**

It looks like a plain request or question about a brand. The Similarweb plugin's listing in the Claude marketplace gives two example prompts:

- "Show me Nike's traffic sources breakdown"
- "What keywords is Adidas ranking for?"

The first asks where a site's traffic comes from, and the second asks about keyword rankings. Both name a company in everyday language, and neither mentions a tool name or uses special syntax. One is phrased as an instruction and the other as a question, so the listing's examples show both forms.